**Finding the Update button for Claude for Android**

*Question:* I've used Android for years and I'm already on the Play Store's "Manage apps & device" screen. I figured the button to update Claude would be sitting right there. Is there another tap I'm missing?

*Answer:* Yes, there is one tap in between. On the "Manage apps & device" screen of the Google Play Store app, go to Updates available and tap "See details." That leads to the "Update" button next to Claude for Android. Tapping "Update" is the final step of the manual update, which you may need when the latest features aren't showing in Claude for Android.